The error `storage_not_approved`, seen on Enterprise Frontier Safeguards (EFS, in beta) requests to Claude Models on Google Cloud (Google managed), calls for checking that the request names an active user profile. A user profile is the per-customer record whose `uprof_` ID a platform sends with each end customer's requests. Timing is worth considering too, since a profile that was just created can take a minute or more to reach Google Cloud.